Work that Claude does on a pull request after `/ship` finishes its review, or after you enter `/steward`, shows up under your own name, since Claude uses your sign-ins to do it. Claude Code calls this continuing activity a watch. It lives in the Claude Code session where you started it, which means that checking its state and ending it both happen at that session's prompt.